**tres-rollup-rules: required steps before creating rules**

The tres-rollup-rules skill in the TRES Finance plugin for Claude Code sets mandatory steps for proposing rollup rules. Claude must always run the Step 2.5 rollup_review gate, a validation of the proposed rules, before presenting anything. After analysis it must produce both an HTML report and a proposal table. Each proposed rule needs an explanation of the reasoning, and a brief conversational summary follows the report. Claude must wait for explicit user approval before calling the create mutation, `createSubTransactionRollupRules`.